Device-specific references form category C of protocol Section 11 in the clinical-trial-protocol skill from Anthropic's anthropics/healthcare repository, and they are written only for device protocols. The skill lists four kinds of FDA documents: the predicate device's 510(k) Summary with its K number, the De Novo Classification Order with its DEN number, the device classification with its product code, and Class II Special Controls Guidance for the device type. The category holds 5-10 references.